**What should the full key policy look like on an AWS KMS key for Claude CMEK?**

A customer-managed encryption key (CMEK) policy has three Allow statements. The first gives your account root `kms:*`, the second lets Anthropic's role encrypt and decrypt for your organization, and the third lets that role describe the key unconditionally.

```json
{
  "Version": "2012-10-17",
  "Statement": [
    {
      "Sid": "AccountRootAdmin",
      "Effect": "Allow",
      "Principal": {
        "AWS": "arn:aws:iam::<AWS_ACCOUNT_ID>:root"
      },
      "Action": "kms:*",
      "Resource": "*"
    },
    {
      "Sid": "AllowAnthropicCMEKCrypto",
      "Effect": "Allow",
      "Principal": {
        "AWS": "arn:aws:iam::915198916910:role/anthropic-cmek-client-us"
      },
      "Action": ["kms:Encrypt", "kms:Decrypt"],
      "Resource": "*",
      "Condition": {
        "StringEquals": {
          "kms:EncryptionContext:anthropic:org_uuid": ["<ORGANIZATION_UUID>"]
        }
      }
    },
    {
      "Sid": "AllowAnthropicCMEKDescribe",
      "Effect": "Allow",
      "Principal": {
        "AWS": "arn:aws:iam::915198916910:role/anthropic-cmek-client-us"
      },
      "Action": "kms:DescribeKey",
      "Resource": "*"
    }
  ]
}
```

Fill in your AWS account ID and your Anthropic organization ID, which is the UUID without `org_`.